**Example prompt for getting Claude Tag to fix CI and answer review comments?**

Post something like this in the Slack thread, substituting your own pull request number and GitHub repository:

```text wrap theme={null}
@Claude watch your PR #562 in acme/data-pipeline. When CI fails, fix it and push. When a review comment arrives, address it and push. Post here after each push saying what changed and why. Done means CI is green and every comment is addressed. I do the approving and merging.
```

The message tells Claude how to react to each event, asks for a report after every push, and defines when the job is finished. Its final sentence expresses what you intend and nothing more. What actually prevents Claude from merging is a branch protection rule restricting who can merge.